**Switching a PHP app from `bedrock-runtime` to `bedrock-mantle`**

Moving Claude traffic between the two Amazon Bedrock integrations changes more than a class name in PHP, because the line that builds the client has a different shape. On `bedrock-runtime` the client came from a static call, `::fromEnvironment()` or `::withCredentials()`, on `Anthropic\Bedrock\Client`. On `bedrock-mantle` that call gives way to direct instantiation with a Region, using the Anthropic PHP SDK's `MantleClient` and its `awsRegion` argument:

```php
use Anthropic\Bedrock\MantleClient;

$client = new MantleClient(awsRegion: $awsRegion);
```